A translation agency's glossary assistant runs on Amazon Bedrock, and a second deployment is starting on Microsoft Foundry. Translators want to resume long conversations on either one without losing what Claude had reasoned out earlier.

Each thinking block has a `signature`, an encrypted copy of the full thinking that the API uses to restore the reasoning, and signatures work across platforms. The stored blocks can travel with the conversation.

Two limits need checking first. Blocks from some models work only in the account that produced them or in a linked account, so the accounts behind the two deployments matter. And on models with preserved thinking, a block is also tied to the system prompt, tools, and messages that came before it. If the new deployment uses a different system prompt or tool list, those blocks no longer follow the content they are tied to.